**Q: Hi! I tidied up last week by putting our Claude API key into a Managed Agents vault, so it's no longer sitting in a repo. That takes it off the removal list, right?**

It stays on the list. For `limited` cloud sandboxes in Claude Managed Agents (beta), keys from the session's organization (the one that runs the session) and from trusted organizations should be removed even when a vault holds them. Handle this as a separate job from the main migration: move the remaining Claude API calls out of the sandbox, then remove the key.

Make calls that save vault credentials from your own machine, CI, or servers. From the sandbox, don't archive or delete a vault or vault credential to replace it. If that call succeeds, the old credential can't be used again, even if saving its replacement fails.